Garner Health, a healthcare technology company, rolled out Claude Code in February to all 550 employees across every function, according to Anthropic's article "Running auto mode in production" of August 7, 2026. The tool is wired into all of the company's core systems, including Salesforce, Zendesk and Snowflake. Employees are encouraged to spend about two hours a week automating the most repeatable parts of their job.